**URL mode elicitation request parameters (MCP SEP-1036)**

A URL mode elicitation request, as specified in Model Context Protocol proposal SEP-1036, sends the user to an external address for an interaction that must bypass the MCP client. The request MUST set `mode: "url"` and carry three string parameters:

- `url`: the address the user should navigate to.
- `elicitationId`: a unique identifier for this elicitation.
- `message`: human-readable text explaining why the interaction is needed.

SEP-1036 is a Final, Standards Track proposal created 2025-07-22. It is preserved as a historical record of the accepted design, so the current MCP specification governs any later changes.